# How to Work Through a Zoom Meeting SDK Electron Build

These steps follow the guidance of `zoom-meeting-sdk-electron`, the Electron skill in the partner-built Zoom plugin of Anthropic's `knowledge-work-plugins` repository.

1. **Lay out the app by lifecycle.** The skill gives the sequence as init -> auth -> join/start -> in-meeting -> cleanup. Plan for all five stages, from initialization at the beginning to cleanup at the end.

2. **Put the credentials on the server.** For the auth stage, the skill says that the SDK key and secret should be kept server-side and that the SDK JWT (JSON Web Token) should be generated on the backend. See `examples/authentication-pattern.md` for token generation and auth callbacks.

3. **Build the join or start flow.** The execution flow for starting or joining a meeting is in `examples/join-meeting-pattern.md`.

4. **Harden raw data and IPC for production.** If the app uses raw data or IPC (inter-process communication) patterns, heed the skill's warning: "Raw data and IPC patterns require explicit security hardening in production." The skill also includes a raw data example, `examples/raw-data-pattern.md`.

5. **Run the checklist.** `RUNBOOK.md` is a preflight and debugging checklist sized at 5 minutes.

6. **Turn to the troubleshooting documents when something breaks.** The skill has three of them, one on common issues, one on version drift, and one on deprecated features and contradictions, all in its `troubleshooting/` folder.